As maintainer of a shared library, Ingrid keeps seeing contributors post the same request to the automated helper on each GitHub pull request. She would rather state the project's preferences once, for everybody.

PR Steward, the agent that works on pull requests in repositories where it's on, starts from default instructions on how to handle failing checks, review comments, and the base branch. These defaults are instructions to Claude, so they describe what PR Steward aims to do. To change most of them for everyone's pull requests in the repository, Ingrid saves her instructions in that repository at this path:

```text
.claude/skills/steward/SKILL.md
```

PR Steward's first comment on a pull request mentions that it checks this location for repo-specific behavior. The file changes most of the defaults, so she shouldn't expect it to override every one.